How are attackers using AI today, and what are security leaders changing in their programs because of it? Anthropic announced a session for Nov 5, 2026, to address both questions, with its own published threat research as the basis for the account of attacker behavior. Anthropic's speakers were to present that material in the webinar titled "The State of Cybersecurity: What Frontier AI Changes for Security Leaders."